Employment counsel for a manufacturer with plants in several states worries that a company-wide edit will leave the state-specific add-ons saying the wrong thing. Those add-ons are state supplements, and Step 4 of the handbook-updates skill in Anthropic's employment-legal plugin covers them. For each supplement listed in `~/.claude/plugins/config/claude-for-legal/employment-legal/CLAUDE.md`, the skill tells Claude to ask three questions. Does this supplement modify the handbook section being changed? Does the change make the supplement obsolete, wrong or incomplete? Does the change create a need for a new supplement in a state that didn't need one before? The third question means the check reaches beyond existing documents. Answers are recorded per state in a table whose action column reads none, update or new supplement needed.